`putHeader` was enough in v2 of the Claude API Java SDK for an interceptor that set its own `anthropic-version`, the header naming the API version. In the release for API version `2026-10-21`, the client has already added the default header when interceptors run, so `putHeader` leaves the request with a second value. Change the call to `replaceHeaders`.

```java
// v2 style: now adds a second anthropic-version value
request.toBuilder()
    .putHeader("anthropic-version", version)
    .build();

// Release for 2026-10-21
request.toBuilder()
    .replaceHeaders("anthropic-version", version)
    .build();
```